After changing a few lines in his working copy, a freelance developer wants to see the effect right away. He needs one command that compiles what is on his disk and then executes it.

For `ant`, the official CLI for the Claude Platform, the GitHub repository anthropics/anthropic-cli provides the `scripts/run` script. It builds the CLI from source code and runs it. The contributing guide shows this example:

```sh
$ ./scripts/run messages create --help
```

The arguments after the script name, `messages create --help`, are the CLI command being tried. Because `scripts/run` covers both building and running, the developer can use it to try the CLI locally with his latest edits included.